A developer's free-form question about a Zoom integration has to reach the right specialized skill, and the handoff should be deterministic: one primary skill, any chained skills, a rationale for the choice, and follow-up questions where they are required. A worked TypeScript model of that routing, written for Node.js 18+ and TypeScript 5+, appears in `routing-implementation.md`. That file is a reference for the `zoom-general` skill in the Zoom plugin, a partner-built plugin kept in the anthropics/knowledge-work-plugins GitHub repository.